**New to this. Where in the Anthropic Terraform deployment data source do I see what the agent was asked to produce and how the result gets judged?**

Look at `initial_events.user_define_outcome` in the `anthropic_beta_deployment` data source. The `initial_events` list holds the events sent to each session right after it is created, and `user_define_outcome` has three read-only attributes:

- `description` is a string that says what the agent should produce. It is the task specification.
- `max_iterations` is a number, the count of eval→revision cycles before giving up.
- `rubric` says how to grade the outcome, as either text or a file reference.

For your question, `description` gives the task and `rubric` gives the grading.